Looking up a Zoom meeting by its ID takes one GET request to `https://api.zoom.us/v2/meetings/{meetingId}`. The request is authorized by an Authorization header made of the word `Bearer` and an OAuth access token, stored here in `token`:

```javascript
const response = await axios.get(
  `https://api.zoom.us/v2/meetings/${meetingId}`,
  { headers: { 'Authorization': `Bearer ${token}` } }
);
```

In the REST API + WebSockets example from the Zoom plugin's guide on retrieving meeting details and subscribing to events, this call is the core of the function `getMeetingDetails`.